A parcel tracking assistant returns lookup results to the model in two styles, since half its OpenAI SDK code is newer than the rest. While tidying up for a Claude test, the developer considers deleting every `name` field from these result messages.

That is safe for only one style in the OpenAI SDK compatibility layer, which lets OpenAI clients call the Claude API. Messages with the `tool` role fully support string content, arrays of `text` parts and `tool_call_id`; their `name` is ignored and can go. Messages with the `function` role fully support string content, and they require `name`, although its value is ignored.

```python
{"role": "tool", "tool_call_id": "CALL_ID", "content": "Out for delivery"}
{"role": "function", "name": "track_parcel", "content": "Out for delivery"}
```

In these Python examples, `CALL_ID` is a placeholder for the real tool call ID.